Claude Haiku 4.5 is open to all Amazon Bedrock customers, and so are Claude Sonnet 5, Claude Opus 4.7, Claude Opus 4.8, Claude Fable 5 and Claude Fable 5.1. Amazon Bedrock sets access criteria for each Claude model individually, so this open status covers those six models. For any other Claude model that you plan to call through Claude in Amazon Bedrock, check the criteria on the Amazon Bedrock model access page of the AWS console.